Release manager Jonas asks developers to paste a note into a spreadsheet whenever Claude Code makes a commit for them. Half the notes never get written.

Claude Code's OpenTelemetry events can record those commits automatically. On v2.1.269 or later, with `OTEL_LOG_TOOL_DETAILS=1` set, a successful `git commit` run by the Bash or PowerShell tool adds three attributes to its `claude_code.tool_result` event:

- `vcs.ref.head.revision`: the commit SHA
- `vcs.ref.head.name`: the branch the commit landed on
- `vcs.ref.head.type`: the value `branch`

A commit made on a detached HEAD omits the name and type, so Jonas's report should key on `vcs.ref.head.revision` and treat the branch as optional. Without `OTEL_LOG_TOOL_DETAILS=1`, these attributes are not included, so he sets it alongside `CLAUDE_CODE_ENABLE_TELEMETRY=1` and a logs exporter.